When a customer's team is to review their own Safety Cases (readable records kept in their bucket), and that customer holds the bucket, the platform serving them routes the customer's Claude traffic through a dedicated path. It carries the customer's bucket and any key, and it is linked to no other customer. In Enterprise Frontier Safeguards (EFS), that path is a workspace linked to the customer alone.